The default scope of a Claude API cost-optimization pass is every place in the project that calls the Claude API. Request builders, agent loops and batch jobs are all included. The default applies only when the developer's request names no location. If the request names particular files or directories, those become the scope and call sites elsewhere in the repository are left out.